**Refactoring notes: splitting an agent that carries every tool**

Before the refactor, a single Claude Managed Agents (beta) agent edited code, reviewed it for races and wrote tests, all with one prompt and one tool list. These jobs need different skills, so each now becomes its own agent, created in the Python SDK with `client.beta.agents.create(name=..., description=..., model=..., system=..., tools=[...])`.

The first step is to derive two tool lists from `agent_toolset_20260401`. They work in opposite directions:

```python
# Reviewer: everything off, then read tools on
read_only = [{"type": "agent_toolset_20260401",
              "default_config": {"enabled": False, "permission_policy": {"type": "auto"}},
              "configs": [{"name": n, "enabled": True} for n in ("read", "glob", "grep")]}]

# Test writer: everything on, then web tools off
no_web = [{"type": "agent_toolset_20260401",
           "default_config": {"enabled": True, "permission_policy": {"type": "auto"}},
           "configs": [{"name": n, "enabled": False} for n in ("web_fetch", "web_search")]}]
```

The reviewer only inspects code, so a short list of enabled tools describes it best. The test writer has to add files and execute a test command, so it is simpler to name the two tools that it gives up.

With `reviewer` and `test_writer` created from those lists, the role of lead goes to an agent whose `multiagent` config refers to the specialists by ID:

```python
multiagent={"type": "multiagent_20261001",
            "subagents": {"type": "enabled",
                          "predefined_agents": [reviewer.id, test_writer.id, {"type": "self"}],
                          "inline_agents": {"type": "disabled"}},
            "workflows": {"type": "enabled",
                          "predefined_agents": [reviewer.id],
                          "inline_agents": {"type": "disabled"}}}
```

Because `inline_agents` is disabled under both keys, the lead delegates to the listed agents and to no others. Names must be unique across the roster. The split is a poor fit for a small single-step task, since every delegation costs a round-trip and a re-briefing.